**I'm tracking open tool calls in a Claude Managed Agents session. Which events open a call, which close it, and how do I match them?**

There are three kinds of call, and each closing event names its call in a different field. The TypeScript reference loop for Managed Agents (beta) stores each call by its event `id` and marks it closed using these pairs:

| Event that records the call | Event that closes it | Field holding the call ID |
|---|---|---|
| `agent.custom_tool_use` | `user.custom_tool_result` | `custom_tool_use_id` |
| `agent.tool_use` | `agent.tool_result` | `tool_use_id` |
| `agent.mcp_tool_use` | `agent.mcp_tool_result` | `mcp_tool_use_id` |

The custom tool result has the `user.` prefix because your client sends it. In code, with `states` as a map from call ID to state, an MCP result is handled as `states.set(event.mcp_tool_use_id, "closed")`.